**Is anything in the Claude Opus 5.6 context besides what I send?**

*I budget context tightly and leave the system prompt empty to save room. Does that mean the model sees only my messages?*

Not quite. The API adds a short note to the system prompt that tells Claude Opus 5.6 roughly how fast it writes, and the model receives this note even when your request has no system prompt at all. There is no request parameter that turns it off. For cost, the note is free: you aren't billed for its text. For space, it isn't: it counts toward the context window and toward any task budget you have set. Leave a little headroom for it when you size prompts close to either limit.